**How do I see all my matters at once in the privacy-legal plugin?**

Run `/privacy-legal:matter-workspace list`. In the privacy-legal plugin of Anthropic's claude-for-legal GitHub repository, a matter is a folder that holds one client's or engagement's context, named by a lowercase, hyphenated identifier called a slug. The `list` subcommand enumerates `matters/*/matter.md` and reads each file's front-matter or first few lines to extract the status. It then prints a table with six columns: Slug, Client, Matter type, Status, Opened and Active. The currently active matter is marked with `*`. If any closed matters exist in `_archived/*`, they appear under a separate "Archived" heading.